A newly connected repository can show a synchronization time on its plugin marketplace even though nothing has synchronized: the value is then the moment the marketplace was created. After an attempt finishes, with any outcome, the value becomes that finish time, and `sync_status` tells how it went. Marketplaces that are not synchronized carry `null`. The Claude Enterprise Plugins API names this field `last_sync_ended_at`.